The September 2026 Anthropic Education Report "How people check Claude's work" used different bases for its two kinds of data. Open-ended accounts were analyzed from all 129 interview transcripts of Claude Academy participants, because partial interviews frequently contained a meaningful work story. Survey figures came only from the subset of participants who reached the survey, so their sample size is n=95–98 depending on the item.